The `instructions` parameter of the Claude Tag Bundle update request clears a Bundle's instructions when its value is an empty string. A Bundle is a named set of access for Claude in Slack, and its instructions are optional. The Claude Tag API is in beta and limited to Claude Enterprise organizations. This Python example empties the text:

```python
client = anthropic.Anthropic()

bundle = client.beta.organization.claude_tag.bundles.update(
    "capp_011CZkZjLP1cWxj5EtMmdgbq",
    instructions="",
)
```